**The setup log complains about `tunnel.domain` and mentions a Secret. I'm on Docker Compose with no Kubernetes anywhere. Did I pull the wrong build?**

That wording is normal. On a Docker Compose install of a Claude Enterprise MCP tunnel, the setup component's log uses the Helm chart's names, so you translate them:

| Name in the log | Docker Compose location |
| --- | --- |
| `tunnel.id` | `TUNNEL_ID` in `.env` |
| `tunnel.domain` | `TUNNEL_DOMAIN` in `.env` |
| A key of the `mcp-tunnel` Secret | A file in `data/` |

A complaint about `tunnel.domain` therefore points you to `TUNNEL_DOMAIN` in `.env`. Correct the cause that follows `init failed`, then run setup again, unless the fix for that error gives another step.